`README.md` in the Anthropic SDK for Python repository is not a place for documentation, according to the repository's `CLAUDE.md` guide. Contributors don't add documentation there, nor links to individual docs pages, nor links to the Markdown guides in the repository. The only documentation link in the file is the one to the docs site. Documentation itself goes on platform.claude.com/docs.